Fatima's web chat window appends every assistant reply as it arrives and never removes anything. A tester reports seeing an outdated reply still sitting above the newer one that was meant to replace it.

The TypeScript Agent SDK tells an application which entries to take down. An `SDKAssistantMessage` has an optional `supersedes` field, an array listing the UUIDs of earlier messages that this message replaces. When such a message arrives, remove the listed messages from your display. Keeping displayed messages keyed by their `uuid` makes that simple:

```typescript
import { query } from "@anthropic-ai/claude-agent-sdk";

const shown = new Map();

for await (const message of query({ prompt: "Hello" })) {
  if (message.type === "assistant") {
    for (const oldId of message.supersedes ?? []) shown.delete(oldId);
    shown.set(message.uuid, message);
  }
}
```

Because the field is optional, the code treats a missing value as an empty list.